An open-source maintainer shows her repository name in the bar at the bottom of Claude Code. Every time she wants the project page, she copies the name and pastes it into her browser by hand.

The Claude Code status line, the bar built from a configured script's output, can carry clickable text. Her script wraps the text in OSC 8 escape sequences, the terminal codes that turn text into a hyperlink. She then opens the link with Cmd+click on macOS, or Ctrl+click on Windows and Linux. The JSON that Claude Code sends on stdin includes `workspace.repo.host`, `workspace.repo.owner` and `workspace.repo.name`, which are absent outside a git repository or without an `origin` remote.

Links work only in a terminal that supports hyperlinks, such as iTerm2, Kitty or WezTerm, so she should check which terminal she runs Claude Code in.